**`refresh_connection()` sends a refresh token twice at most**

`refresh_connection()` caps each call at two POSTs of the same `request` in Anthropic's Python sample for Linked billing customer tokens (Claude Platform OAuth, beta). The second follows only a lost first request, and it's skipped once more than 4 seconds have passed. A read timeout takes 10 seconds, so it leads directly to `RefreshOnHoldError` without a resend. Leave extra retry wrappers off this call: a late retry ends the customer's link.

```python
if lost:
    if time.monotonic() - started > SECOND_REQUEST_DEADLINE_SECONDS:  # 4
        raise hold_error(connection_id, "A refresh got no usable answer.")
```